Nimble, a web search and extraction connector in the Claude marketplace, handles queries in two steps according to its listing. First, Nimble routes each query to the right sources. Second, it returns the results as structured JSON instead of noisy text. Both points are claims made on Nimble's listing page on claude.com.